`latest_version_id` points to an Agent Skill's newest version in Claude Skills API responses when the `skills-2025-10-02` beta header is absent. Its value is a version ID such as `"skver_01AbCdEfGhIjKlMnOpQrStUv"`, and `GET /v1/skills/{skill_id}/versions/latest` resolves the newest version in one call. With the beta header, the pointer is `latest_version`, an epoch-microsecond string such as `"1759178010641129"`.